**Q: I found a file called `skill-creator-original.md` inside Anthropic's plugin-dev plugin. What is it for?**

That file preserves the original text of the skill-creator skill. It sits at `references/skill-creator-original.md` within the skill-development skill of plugin-dev, a toolkit for developing Claude Code plugins in the GitHub repository anthropics/claude-plugins-official.

The skill-creator skill is a guide for creating effective skills. Its frontmatter description says it should be used when users want to create a new skill, or update an existing one, that extends Claude's capabilities with specialized knowledge, workflows or tool integrations. It therefore applies to someone revising a skill they already have as well as to someone building one for the first time.